**Annotated change ticket: disable Anthropic Human Review in one Claude Platform workspace**

**Change.** Turn off Anthropic Human Review, the step in which a specialized Anthropic team can look at what automated safety monitoring finds. The workspace stays on Anthropic-managed storage.

**Prerequisite: program access.** This change relies on Enterprise Data Controls, which is in beta on Claude Platform. An eligible enterprise organization obtains it, together with Enterprise Frontier Safeguards, by accepting terms at platform.claude.com/settings/programs, the Programs page of the Claude Console. The beta is offered under the organization's agreement with Anthropic, such as the Internal use only terms, the Commercial Terms of Service, and the Service Specific Terms.

**Implementer.** Assign the ticket to an Organization Admin. The setting is on the Data retention page, platform.claude.com/data-controls/retention.

**Impact check.** Answer each line before approval.

| Does the workspace use… | Effect with review off |
| --- | --- |
| App Attest | It doesn't work. |
| Claude Managed Agents dreams | They stop. |
| Claude Managed Agents sessions | New and existing sessions can stop. |
| Batch API | It can't be used if the organization has a Legacy Zero Data Retention (ZDR) arrangement. |

**Verification window.** The new setting can need up to 2 hours to apply. A test run minutes after saving may still reflect the old setting, so schedule verification after the full 2 hours.

**Out of scope.** This ticket configures a single workspace. If the goal is to enforce a review setting across new workspaces, open a second ticket to set a workspace policy, which is done on the same Data retention page.